**Multiple global entry points on one connector**

Global entry points, the tool marks that let Claude list an MCP App on the Artifacts page, aren't restricted to one per connector. A remote connector can mark several tools, and Claude can list one app for each marked tool. There is a caveat for connectors with many marks: some of their apps may not get a tile on the Artifacts page, even when those apps meet every condition for being shown.